A QA engineer has tested model features for a year by comparing answers with expected ones. Now she has been handed an agent that investigates invoices, and her usual method doesn't seem to cover it.

Anthropic's article "Don't let infrastructure slow down your agent build" explains why by separating three cases. A single LLM (large language model) call can be tested by comparing its output with an expected one. A workflow follows a path set in code, so each step can be tested the same way.

An agent is different because it acts on systems over many steps. Testing it needs three things: tools to call, data behind those tools, and a way to check what changed. In the article's hypothetical accounts payable example, the agent reads the invoice, purchase order and goods receipt and looks up contract terms, so her tests need tools and data for those lookups.